Writing a custom parser for a lab instrument file is preceded by four required steps when the target is Allotrope Simple Model (ASM) output. Claude is told to begin by seeing if allotropy supports the instrument, since a native parser should be used when it exists. Next comes locating a reference ASM file in `references/examples/` or from the user, followed by reading the instrument's guide in `references/instrument_guides/`. The last step is running `validate_asm.py --reference <file>`. Together these form the pre-parsing checklist of instrument-data-to-allotrope, a skill in the bio-research plugin of Anthropic's knowledge-work-plugins repository.